# Incident review: a Claude Tag allow entry lost its `GET` access

**Background.** Our Bundle has an allow entry, a domain entry that lets matching requests through, which listed `GET`, `HEAD`, and `OPTIONS` for a ticketing service. We manage it with the Python SDK through the Claude Tag API (beta, Claude Enterprise organizations only), in an environment that Anthropic hosts.

**What happened.** An engineer wanted to permit `POST` as well and sent `match={"methods": ["POST"]}`. The update succeeded, and `GET` requests to the service were then refused, because no other entry or credential matched them.

**Cause.** A list in an update overwrites the stored list and is never merged into it. The entry ended up with `POST` as its only method. Everything that the request omitted, such as `path_patterns` inside `match` and the `action`, kept its value.

**Fix.** We sent the complete list:

```python
import anthropic

client = anthropic.Anthropic()

domain = client.beta.organization.claude_tag.bundles.domains.update(
    "apr_01Tk7mWb4XcQ9dF2yLs8Vn3e",
    bundle_id="capp_011CZkZjLP1cWxj5EtMmdgbq",
    match={"methods": ["GET", "HEAD", "OPTIONS", "POST"]},
)

print(domain.action.type)
```

The entry's `apr_` ID goes first as a positional argument, while `bundle_id` and `match` are keywords. The call returns the updated entry, which let us confirm that the action was still `allow`.

**Follow-up actions.**

- The script now reads the entry first and builds each new list from the stored items.
- When it reuses a fetched entry as an update body, it keeps `match` and `action` only and strips `match.condition`, which the API can't set.
- It rejects any list with fewer than 1 or more than 100 items, since the API answers such a list with a `400` that has no error code.